Lucía, a consultant auditing a client's legacy codebase, has built a specialist helper inside her Claude Code plugin for in-depth code study. She wants a short command that hands a chosen file to that helper.

The helper is a plugin agent. According to the command-development reference in Anthropic's plugin-dev plugin, a plugin command can trigger one by naming it in the prompt, and Claude will automatically use the Task tool to launch it. The agent must be defined in the plugin's `agents/` directory, and it has access to the same plugin resources. The reference's example names an agent called code-analyzer:

```markdown
---
description: Deep analysis using plugin agent
argument-hint: [file-path]
---

Initiate deep code analysis of @$1 using the code-analyzer agent.
```

`@$1` references the file passed as the first argument. The example closes by noting that it uses the Task tool to launch the agent.